Lesson plans from a teacher's-aide app used to fit comfortably under a tight output cap. After the developer turned on adaptive thinking for Claude Sonnet 4.6, some plans end halfway through the activities list, and those responses carry `stop_reason: "max_tokens"`.

Adaptive thinking (`thinking: {type: "adaptive"}`) lets Claude determine when and how much to think, and that thinking counts toward the same cap as the reply. `max_tokens` limits a request's total output, thinking and response text combined, so it must leave room for both. The field is `maxTokens` in Java and PHP and `MaxTokens` in C# and Go.

There are two fixes when a response ends with `stop_reason: "max_tokens"`. The developer can raise `max_tokens`, or lower the effort level in `output_config.effort`, the setting that controls thinking depth.